**How long a session's read deny lasts in Anthropic Sandbox Runtime on Windows**

A read deny requested by one sandbox session lasts for that session and no longer in Anthropic Sandbox Runtime on Windows (alpha). Nothing about it is stored with the grant that opens the user's profile to sandboxed commands for reading. Placing such a deny on a file within a writable directory listed in `allowWrite` causes no problem. The denies come from the session's `denyRead` and `credentials.files` entries, and the component that writes them on each granted path they cover, with release at session end, is `srt-win`.